# Exercise: Complete a Claude Managed Agents Definition in Go

**Task.** You are building `anthropic.BetaAgentNewParams` for `client.Beta.Agents.New` in the beta Claude Managed Agents API. `MCPServers` already declares an MCP server (an external tool provider) whose `Name` is `"github"`. Write the `Model` and `Tools` fields so that the agent:

1. runs on `claude-opus-5-6`,
2. has the agent toolset with auto as its default permission policy,
3. has web search disabled,
4. can use the GitHub server's tools.

**Solution.**

```go
Model: anthropic.BetaManagedAgentsModelConfigParams{
    ID: "claude-opus-5-6",
},
Tools: []anthropic.BetaAgentNewParamsToolUnion{
    {
        OfAgentToolset20260401: &anthropic.BetaManagedAgentsAgentToolset20260401Params{
            DefaultConfig: anthropic.BetaManagedAgentsAgentToolsetDefaultConfigParams{
                PermissionPolicy: anthropic.BetaManagedAgentsAgentToolsetDefaultConfigParamsPermissionPolicyUnion{
                    OfAuto: &anthropic.BetaManagedAgentsAutoPolicyParam{},
                },
            },
            Configs: []anthropic.BetaManagedAgentsAgentToolConfigParamsUnion{
                {OfWebSearch: &anthropic.BetaManagedAgentsWebSearchToolConfigParams{Enabled: anthropic.Bool(false)}},
            },
        },
    },
    {
        OfMCPToolset: &anthropic.BetaManagedAgentsMCPToolsetParams{
            MCPServerName: "github",
        },
    },
},
```

**Notes on each requirement.**

For the first, the model ID is wrapped in a config struct that sits next to `Name`, `MCPServers` and `Tools`.

The second is met under `DefaultConfig`, where `PermissionPolicy` is a union and `OfAuto` selects the auto policy.

Requirement three concerns a single tool, so it belongs in the toolset's `Configs` slice. Web fetch can be switched off the same way by adding `{OfWebFetch: &anthropic.BetaManagedAgentsWebFetchToolConfigParams{Enabled: anthropic.Bool(false)}}`.

The fourth needs an `OfMCPToolset` entry, and its `MCPServerName` repeats the `Name` given in `MCPServers`.

One structural point spans requirements two and four: the agent toolset and the MCP toolset share one `Tools` slice, each as its own element.